**Q: We run Claude Code through Amazon Bedrock. I figured voice dictation transcribes on my own machine, so the provider shouldn't matter, right?**

It does matter, because Claude Code voice dictation does not process audio locally. The recording is streamed to Anthropic's servers, and the transcription happens there. That speech-to-text service is offered only when you authenticate with a Claude.ai account.

A Bedrock configuration therefore cannot use dictation. The same restriction applies when Claude Code is set up with an Anthropic API key directly, with Google Cloud's Agent Platform, or with Microsoft Foundry. To speak your prompts, you need a Claude Code session signed in through Claude.ai.